**How do I get a file's contents into an `ant` request without pasting it?**

*I've just started with Anthropic's `ant` command-line tool for the Claude API. My system prompt lives in a text file. Do I have to paste it into the request each time?*

No. Use an `@file` reference, which is a string that starts with `@` followed by a path. When `ant` finds one in a request body passed on stdin, or in a structured flag value (a flag that takes relaxed YAML or JSON), it replaces the string with the contents of that file. Put quotes around the value:

```sh
ant beta:agents create <<'YAML'
name: Research Agent
model: claude-opus-5-6
system: "@./prompt.txt"
YAML
```

The agent is created with the text of `prompt.txt` as its system prompt.